### Sorting context rows into used, free, buffer and deferred

Code that groups a session's context totals shouldn't match on a row's display `name`. The TypeScript Agent SDK, from v0.3.268 onward, labels every row in the `categories` array of the `getContextUsage()` response as `"used"`, `"free"`, `"buffer"` or `"deferred"`, matching the values of the `SDKContextUsageCategory` type. That label is the row's `kind` field, and it is the one to classify on.

```typescript
// q is the Query object that query() returned
const { categories } = await q.getContextUsage();
for (const row of categories) {
  console.log(row.kind, row.tokens);
}
```